Starting Claude from another workflow, or from an outside service, by way of an API-triggered event was a goal in Anthropic's plan for `v1.0` of the Claude Code GitHub Action. To make that possible, the action's roadmap listed support for two event types, `workflow_dispatch` and `repository_dispatch`. As with the rest of that roadmap, the plan could change with user feedback and development priorities.